**The Secret that `helm uninstall` leaves behind**

The Secret named `mcp-tunnel` can hold a certificate authority (CA) that is already on a Claude Enterprise MCP tunnel, and setup keeps that CA when it runs again. Helm and Argo CD installs must therefore retain the Secret through a rerun. On Docker Compose, the `data/` directory plays the same part and must also stay. This Helm command, used after a failed first install, does not remove the Secret:

```bash
helm uninstall mcp-tunnel -n mcp-tunnel
```